A handler that sleeps until it is called, then polls for work, is one way to run self-hosted workers for Claude Managed Agents (beta). Build it with a Python, TypeScript or Go SDK worker, because the `ant` CLI worker cannot be triggered by webhooks. Anthropic must be able to reach the handler's webhook endpoint. The event that wakes the handler is `session.status_run_started`.